**Q: What can I hand to `subscribe()` when streaming Claude asynchronously from Java? I've only seen the lambda version.**

In the Anthropic Java SDK, `client.async().messages().createStreaming(params)` returns a `com.anthropic.core.http.AsyncStreamResponse`, and `subscribe()` is how you consume it. Three forms are worth knowing.

The first is a plain lambda that receives each chunk. The second is an `AsyncStreamResponse.Handler`, whose `onNext` and `onComplete` methods suit code that has to deal with errors or the end of the stream. The third is a chunk lambda plus an `Executor`, which moves the stream to an executor of your choice.

```java
// Lambda only
client.async().messages().createStreaming(params).subscribe(chunk -> {
    IO.println(chunk);
});

// Lambda plus executor
Executor executor = Executors.newFixedThreadPool(4);
client.async().messages().createStreaming(params).subscribe(
    chunk -> IO.println(chunk), executor
);
```

Each chunk is a `RawMessageStreamEvent`.